Fetching deliverables the instant the last grading verdict arrives can be too early in Claude Managed Agents (beta). Take an outcome (a task scored by a grader against a rubric) that uses up its iteration cap without meeting the rubric. No more grader cycles follow, yet the agent may revise the artifact one more time before the session turns `idle`. A client should collect output files once the session is idle. The `span.outcome_evaluation_end` result that marks this situation is `max_iterations_reached`.